An operations manager has been asked whether connecting the company's business records to Claude would cover what her team looks up, mainly suppliers, budgets and contracts. Before recommending anything, she wants to see exactly which functions are on offer.

The Campfire listing in the Claude marketplace answers this under the heading "Tools". Campfire is an ERP (enterprise resource planning system), and its listing names 12 tools:

- `get_accounts`
- `get_aging`
- `get_budgets`
- `get_contracts`
- `get_departments`
- `get_entities`
- `get_tags`
- `get_transactions`
- `get_vendors`
- `balance_sheet`
- `cash_flow_statement`
- `income_statement`

Nine of the names begin with `get_`, and the other three are named for financial statements. The manager can compare the list with her team's needs: `get_vendors`, `get_budgets` and `get_contracts` carry names matching the three topics she was asked about. The list appears at claude.com/marketplace/plugins/campfire.